**Code review: building the body for a Claude API memory update (Python)**

A teammate submitted this helper, which builds the JSON body for the beta Update a Memory endpoint, `POST /v1/memory_stores/{memory_store_id}/memories/{memory_id}`. A memory is a text document at a path in a memory store, and several jobs write to the same one.

```python
def build_body(new_text):
    if len(new_text) > 102400:
        raise ValueError("too large")
    return {"content": new_text}
```

**Comment 1: the size check counts characters.** The `content` parameter holds UTF-8 text with a maximum of 100 kB, which is 102,400 bytes. Python's `len` on a string counts characters, so text with multibyte characters can pass the check and still exceed the limit. Encode first.

**Comment 2: the write is unconditional.** Without `precondition`, the update applies whatever the memory currently holds, so one job can overwrite another's edit. Add a precondition with `type` set to `"content_sha256"` and a `content_sha256` field carrying the expected hash of the stored memory. That hash is 64 lowercase hexadecimal characters (`^[a-f0-9]{64}$`), typically the one that a previous read or list call returned.

**Comment 3: handle 409.** When the condition fails, the request fails with HTTP status 409 and the update does not apply. The caller should treat this as a signal to fetch the memory again.

**Comment 4: `content` is optional.** Leaving it out keeps the stored text, as in a rename-only update, so the helper should allow for no new text.

```python
def build_body(expected_sha256, new_text=None):
    body = {"precondition": {"type": "content_sha256",
                             "content_sha256": expected_sha256}}
    if new_text is not None:
        if len(new_text.encode("utf-8")) > 102400:
            raise ValueError("too large")
        body["content"] = new_text
    return body
```